Linked cloud account setup in the Verification Portal runs through three stages in a fixed order. First, you identify the cloud account, which is an AWS account, Google Cloud project, or Azure subscription. Second, you grant verification access. Third, you verify. The account isn't linked while its status on the **Linked accounts** page is **Waiting for verification** or **Verification failed**.